`type` and `skill_id` are the two fields that each entry in `container.skills` carries on the Claude API. Together they identify one Agent Skill, a package of instructions and resources that Claude uses when it fits the request. The pattern does not change with the Skill's origin: an Anthropic pre-built Skill such as `docx` and a custom Skill uploaded through `/v1/skills` are both declared with these fields. The request also needs the code execution tool.